**Q: I maintain a couple of mods for Claude Code and skipped a few releases. What did 2.1.292 give mod authors?**

Claude Code 2.1.292 made three additions for mods. The first is `prompt.autocomplete`, an event that a mod hooks to add its own rows to the prompt box's autocomplete list.

Prompt caching in `$.model.complete` is the second. The `prompt` and `system` fields take blocks of text, and setting `cache: true` on a block caches the request up to that block.

Third, workflow agents were added to the `agent.spawn` mod hook, together with their run and index, so a mod can refuse them.